**An unfamiliar error while verifying a tunnel image**

You pulled a container image for an MCP tunnel in Claude Enterprise, ran verification, and got a message that is neither `tuf refresh failed` nor `no signatures found`. No self-service fix exists for that case, so take it to your Anthropic account team. Until verification passes, leave the image unused; the same holds for a Helm chart. The check that blocks you here is cosign release verification.